**Generic dispatcher tools and preserved thinking**

A generic dispatcher tool is a single declared tool that stands in front of several callable tools, whose names are listed in the system prompt. With this design, adding or removing a callable tool edits `system`. That breaks preserved thinking, the Claude API check on models such as Claude Fable 5.2, Opus 5.5+ and Claude Haiku 5.5 that binds each `thinking` block to the system prompt, tools and messages before it. Keep the prompt fixed and announce each change in an appended message, such as "You can now call X".